To answer several independent questions at once with the Claude Messages API in Python, send one request per question from a thread pool, each carrying a fresh `messages` array and a brief system prompt. Collect the answers, pair them with their questions, and pass them to the main agent in a single user turn labeled "Subagents' findings" so that it can make the final decision. Below, `subagent` is your function that sends one such request and returns its seconds and its answer. The per-question requests are subagents, and the main agent is the orchestrator.

```python
with ThreadPoolExecutor(max_workers=len(QUESTIONS)) as pool:
    found = list(pool.map(subagent, QUESTIONS))  # each item: (seconds, answer)

findings = "\n".join(f"{q}\n{answer}" for q, (_, answer) in zip(QUESTIONS, found, strict=True))
messages = [{"role": "user", "content": f"{CLAIM}\n\nSubagents' findings:\n{findings}"}]
```